# Questions and Answers: From a Local Folder to a Working Custom Skill on the Claude API

Agent Skills are folders of instructions, scripts, and resources that extend Claude. Custom Skills are the ones you upload. The code here uses the Python SDK.

**How do I upload a whole directory?** Use `files_from_dir()` in the Python SDK, `Upload::from_dir()` in the Rust SDK, or `ant apply` in the CLI.

**Must I supply a `display_name`?** No. If you omit it, it derives from the `name` field in the Skill's `SKILL.md` file. An explicit value can be up to 255 characters.

**Can two Skills share a display name?** Yes, since `display_name` need not be unique within the workspace. Print each Skill's `id` alongside it to tell them apart.

**How do I see only my workspace's uploads?** Filter with the `source` parameter. Without it, the list also includes Anthropic's pre-built Skills.

```python
client = anthropic.Anthropic()

for skill in client.skills.list(source="custom"):
    print(skill.id, skill.display_name, skill.source.type)
```

**Where do I find a Skill's newest version ID and creation time?** Retrieve the Skill:

```python
skill = client.skills.retrieve(skill_id="skill_01AbCdEfGhIjKlMnOpQrStUv")
print(skill.latest_version_id, skill.created_at)
```

**Can my Skill run beside pre-built ones?** Yes. One Messages API request can combine several Skills for a complex workflow, such as analyzing sales data and creating a presentation. Pass these values as the `container` and `tools` parameters of `client.messages.create()`:

```python
container = {
    "skills": [
        {"type": "anthropic", "skill_id": "xlsx", "version": "latest"},
        {"type": "anthropic", "skill_id": "pptx", "version": "latest"},
        {"type": "custom", "skill_id": "skill_01AbCdEfGhIjKlMnOpQrStUv", "version": "latest"},
    ]
}
tools = [{"type": "code_execution_20250825", "name": "code_execution"}]
```